Checking that debits and credits balance, spotting failed syncs and recurring error patterns, finding missing account mappings, and counting ready versus misconfigured entries by configuration status are the four analyses listed for TRES Finance ERP exports. The exports in question are ERP Pre-Sync and ERP Post-Sync. The list is part of the tres-report-analyzer skill within the TRES Finance plugin for Claude Code.